# Questions from authors of user-installed Claude Code plugins about sec-default

sec-default is the Claude Code mod that protects an organization's permission controls from plugins in the user tier, the tier of plugins a person installs.

**Does my `tool.check` hook cause an extra run?**
Not if it only listens or only tightens. sec-default first runs the chain as it is and passes the answer unless a link that may hold a person's plugin rewrote the verdict. Loosening is a rewrite, and so is keeping the decision under another reason, rule or hook.

**How does it tell?**
It reads `next.trace`. A link that skipped `next` is measured against a deny. The engine batches neighbouring plugins that share a worker under the first member's tier, so `prepend` entries beneath sec-default count as well as `user` ones.

**Can my plugin raise its own ask?**
Yes, over an allow or over an ask that names nothing, where it stands as the stricter answer. It is held, with a notice to the person, over an ask naming a settings rule (`rule`), a classic hook (`hook`), a setting (`setting`), an organization's ask cap (`ceiling`) or a plugin, and over one where `e.approver` is `host`.

**Can the person save a rule to end my ask?**
A rule for the whole tool is not kept, and a narrower saved rule settles nothing while the hook asks.

**Can my allow settle the plain prompt?**
The plain prompt is an ask that names nothing and that no host answers. Among other cases, it holds where managed settings set any key under `permissions`, or `allowManagedPermissionRulesOnly`, `autoMode`, `disableAutoMode`, `isolatePeerMachines`, `sandbox`, `hooks.PermissionRequest` or the `allowModsToOverrideDenyRules` option, whatever the value. An administrator's `true` on that option lifts the hold.